**I'm new to evals. When Claude declines to do one of my test cases, is that an error I should exclude like a timeout, or just a zero?**

Treat a refusal as a graded outcome. It is not an error, so it doesn't belong with timeouts and other attempts that never yielded anything scorable. It shouldn't vanish into the general pile of zeros either. Record refusals as their own metric.

The reason is that a zero can mean two different things. A refusal-zero means the model declined, and a capability-zero means it attempted the task and failed. Summed together, they hide which one is driving the score. Two prompts could show the same number of zeros while one mostly produces refusals and the other mostly produces wrong answers.